The Ask Analytics connector, which links Claude to Rystad Energy's analytics library, provides two tools:

```
get_latest_sync_date
get_relevant_documents
```

The pair lines up with the connector's two functions. It reports when the library was last synced, and it finds relevant documents by query, returning their key content and metadata.